**Q: I had Claude write our nonprofit's AI policy and we put a yearly check on the calendar. That's enough, right?**

Probably not on its own. Claude Academy's "Generate an AI policy" use case points out that the AI landscape changes rapidly, so a policy that gets looked at only once a year can fall behind what your staff are actually doing. Keep the annual review, but treat it as the minimum. Pair it with review triggers, meaning events that prompt an interim update whenever they occur. The recommended triggers are adopting a new AI tool, a policy violation, a change in regulations, and new guidance from your sector. With those in place, the policy Claude drafted can be revised in March if something happens in March, instead of waiting for the scheduled date.